**Glossary: terms in a Sign in with Claude ID token signature check**

The terms below appear when an app verifies ID tokens from Sign in with Claude. The feature is in beta, so its endpoints, parameters and behavior can change.

**ID token.** The token that a sign-in with Claude gives the app. Anthropic signs every one, which lets the app confirm that the token is real.

**ES256 and RS256.** The two algorithms that Anthropic can sign with. An app receives ES256 signatures until someone switches it to RS256 in the Claude Console.

**ID token signing algorithm.** The field on the app's **Settings** tab in the Claude Console, and the only control over how Anthropic signs that app's ID tokens. WorkOS has a field with the same name, but like any library or service setting it determines only which tokens are accepted.

**`alg`.** The header value that names the signing algorithm. A hand-written verifier compares it with the algorithm on the **Settings** tab and rejects any other value. The exception is an algorithm switch, during which ES256 and RS256 are both accepted.

**`kid`.** The header value that names the signing key. The right key is the one whose `kid` and `alg` both match the header.

**`jwks_uri`.** The entry in the discovery document that says where to fetch the signing keys.

**Key rotation.** The signing keys change over time. When none of the fetched keys matches the header, the verifier fetches from `jwks_uri` again, and it rejects the token if the fresh set also has no match.